**Q: What commands come with the Customer Support plugin for Claude?**

The Customer Support plugin in the Claude marketplace lists five slash commands, each matched to one support task:

- `/triage` categorizes and routes tickets.
- `/research` looks up answers across your connected tools.
- `/draft-response` writes customer-facing replies.
- `/escalate` builds escalation briefs for issues that need engineering or product attention.
- `/kb-article` creates self-service content from resolved cases.

Taken in that order, they run from sorting a new ticket, through finding and writing an answer, to escalating a harder issue and documenting a solved one.